A sports-statistics service is writing a setup checklist for using an encryption key of its own with the workspace that generates match recaps. The first draft has a single step, "add our key", and the developer cannot find one call that does all of it.

Customer-managed encryption keys (CMEK) in the Claude Platform Admin API involve two resources. The key itself is an external key at `/v1/organizations/external_keys`, handled in the Python SDK with `create` and `validate` on `client.beta.organization.external_keys`. The link to a workspace lives on the workspace, and it is set by updating that workspace with the `external_key_id` parameter:

```python
client.beta.organization.workspaces.update("<workspace-id>", external_key_id="ekey_...")
```

The checklist therefore has a key part (`external_keys.create`, `external_keys.validate`) and a workspace part (`workspaces.update`). These accessors are in SDK releases from August 26, 2026 on.